**Time-matters instruction plus elapsed time: reach and caveat**

The time-matters instruction and the elapsed-time display are two prompt changes for Claude API workloads. One tells the model that speed is important; the other shows it how long the task has run, against any limit. Most limits exist to bound the slowest tasks, whereas this pair is aimed at the typical task as well as the slow tail. Anthropic documents a measured effect for them, tied to one specific placement in the prompt. An application that places the text differently cannot assume those figures. Pressure to finish can cost quality, so check the eval.